**I thought `include_inherited` was only for fetching one channel. Does it belong on the Claude Tag list calls as well?**

Yes. For an organization-wide audit with the Claude Tag API (beta, Claude Enterprise organizations only), set `include_inherited` to `true` on List Slack Workspaces, then set it the same way on List Slack Channels for each workspace. It is the same parameter that makes a single channel read return the settings that apply, with inherited values counted.

The spelling changes in some SDKs:

| SDK | Parameter |
|---|---|
| Python | `include_inherited` |
| Java, PHP | `includeInherited` |
| C#, Go | `IncludeInherited` |

Both lists are paginated, so read every page.